Gus wrote error handling that prints "personal marketplace, skipped" whenever his request to change a plugin installation default comes back with a 403. A reviewer at his Claude Enterprise company asks whether that message is always right.

The status alone doesn't settle it. The Claude API's Update Plugin Marketplace endpoint (`POST /v1/organizations/plugin_marketplaces/{marketplace_id}`) does answer 403 for a member's personal marketplace, but it can also return the error code `sandbox_egress_restricted` with HTTP status 403. That code appears in the response body as the value of `error.details.error_code`. Gus should read that field and handle `sandbox_egress_restricted` as its own case. His handler also needs a fallback, since any method can return the general HTTP errors as well.

The Plugins API is available to Claude Enterprise organizations only, not to Claude Platform (Claude Console) organizations or organizations with HIPAA readiness enabled.